For far fewer permission prompts in Claude Code while keeping safety checks running in the background, the right choice is auto mode, where a classifier model evaluates actions in your place. The other way of cutting prompts, `bypassPermissions` mode, leaves most tool calls unreviewed. Choosing it means that a prompt injection or an unintended action may proceed with nothing checking it.